`programs` is the field of a Claude Platform user profile that shows which Anthropic programs apply to it. A user profile represents one end customer of a platform, and the field is read after retrieving the profile. In the C# and Go SDKs it is named `Programs`. It holds one key per program, such as `cyber` or `efs` (Enterprise Frontier Safeguards), written `Cyber` and `Efs` in C# and Go. Every user profile has every key.